The SEP sponsor has a bounded review role under SEP-2484, a Model Context Protocol (MCP) proposal created 2026-03-27. The sponsor verifies that the traceability file, which maps each normative requirement to a conformance check or an exclusion, is complete. Deciding what counts as a normative requirement is also the sponsor's call. Test code is outside this role, since it goes through the conformance repository's normal PR review.